**Q: What happens when I pick an SSH host in Claude Desktop on 3P? Does it respect my SSH config, and does it put anything on the server?**

Yes to both. To start an SSH remote session (version 1.40609.0 or later), Claude Desktop on third-party (3P) first connects to the chosen host through your device's OpenSSH client or its own built-in SSH client. It applies the host's entry from your device's `~/.ssh/config`. If the host asks for a password or a one-time code, the prompt appears in the app.

Next it deploys a remote server and the Claude Code engine under `~/.claude/remote/` in the SSH user's home directory on the host.